A controller at a small digital-asset fund already keeps the firm's books in TRES Finance and works in Claude Code most days. She wants to know whether TRES Finance offers something of its own that brings crypto bookkeeping into Claude Code.

The Claude plugin marketplace lists the TRES Finance Plugin, which describes itself as "the first official TRES Finance plugin for Claude Code." By its own description it covers three areas: blockchain accounting workflows, ledger management and transaction analysis. Those areas match her work, since she maintains a ledger of on-chain activity and has to analyze its transactions. The listing at https://claude.com/marketplace/plugins/tres-finance-plugin has an "Add to Claude" button, and it shows what is included: a connection to TRES Finance and a set of skills for particular accounting tasks.